**The Confidence Plugin for Claude Code**

Confidence is Spotify's platform for feature flags, experiments and A/B testing. A feature flag is a switch that controls how a feature behaves in an application, and an A/B test compares two variants of a feature. The Confidence plugin, listed in the Claude plugin marketplace, brings this platform into Claude Code. A developer can reach Confidence flags, experiments and migration tools directly from the editor.

The connection to the Confidence platform runs through MCP servers. MCP, the Model Context Protocol, lets Claude call the tools of an outside service. Through these servers the plugin supplies tools for six operations on feature flags:

1. create
2. list
3. update
4. resolve
5. target
6. archive

Reference material is reachable in the same place. A developer can search the Confidence documentation and the SDK integration guides without stepping out of the current workflow.

Flag work is requested in ordinary language. The plugin's marketplace listing gives three sample requests, and each one corresponds to one of the six operations. "create a feature flag for the new checkout flow" asks for a new flag. "list all active flags" asks for the flags that are currently active. "resolve flag values for user segment X" asks which values the flags take for a given segment of users.